Just-in-time (JIT) provisioning and SCIM directory sync are two ways to add users to a Claude or Claude Console organization from an Identity Provider (IdP). JIT is offered on Team plans, Enterprise plans and Console organizations. SCIM directory sync has a narrower reach: it covers Enterprise plans, Console organizations with their own parent organization, and Console organizations joined to an Enterprise parent organization. Team plans cannot use SCIM, and neither can a Console organization that is joined to a Team plan's parent organization.